Writing an article on computer-designed antibiotics, a science journalist asks whether molecules proposed by a model have shown any effect in real experiments.

Basecamp Research gives two results in its listing for EDEN by Basecamp Research, a connector in the Claude marketplace. EDEN is the company's biological foundation model, and one of its capabilities designs antimicrobial peptides (AMPs). The first result, according to Basecamp Research, is that 97% of EDEN-designed AMPs are active in the lab. The second is that one candidate showed efficacy in mice comparable to last-resort antibiotics.

To report these accurately, the journalist should credit both claims to Basecamp Research and keep their scope: the 97% figure concerns lab activity, and the mouse result concerns a single candidate. The connector is for research use only.